A sheet-music app converts plain-text melodies into a notation format with a Claude API call. The team runs its new eval (a scored set of test cases) on three prompt variants, and every variant lands near 0%. One engineer wants to declare the task beyond reach.

A bug is the likelier explanation. When everything scores roughly 0%, a broken case or a broken grader (the code or judge that decides pass or fail) is more often the cause than a truly impossible task. A quick spot-check is to run each case's reference answer through the grader and see whether it passes.

Similar suspicion applies to an item where a clearly weaker variant beats a clearly stronger one. A real inversion can happen, but a case or grader bug is far more often behind it. The team should inspect cases and grader before drawing conclusions about the model.